Making business, closed and holiday call routing consistent across users, auto receptionists and call queues is an administrative job that Zoom Phone's call handling APIs can be used for. The Zoom Phone skill in the partner-built Zoom plugin for Claude, kept in Anthropic's `knowledge-work-plugins` GitHub repository, describes this use of those APIs as a scenario named Call Handling Admin Automation.